A photo-book service lets customers pull pictures from their accounts at an outside image-hosting site. Its prototype fetches each customer's access token from a table and hands it over afresh every time an agent run begins, which means the same plumbing is repeated for every order.

Vaults in Claude Managed Agents are designed for this job. A vault is a store of per-user credentials for third-party services. The flow has two steps. First, register the customer's image-hosting credentials in a vault, which is done once. Then, when you create a session to lay out that customer's book, reference the vault by its ID. A returning customer's next session points to the same ID, with no second registration.